To make BigQuery or another of Google's remote MCP servers available to users of Claude Desktop on third-party inference, an admin goes to claude.ai, opens **Organization settings** to reach the Enterprise Admin Console, and finds the **Connectors** page listed under **Desktop 3P**. A new server is created there with **Add → Blank**, completed, and stored with **Save changes**. The list that holds these entries is called **Managed MCP servers**.